Jamal works alone as a medical billing consultant. Whenever a client sends a list of doctors, he switches between Claude and a browser tab, copying provider details across by hand. He would like Claude to fetch those details itself.

Connecting the NPI Registry connector gives Claude access to the CMS National Plan and Provider Enumeration System (NPPES), where US healthcare providers are listed by National Provider Identifier (NPI). An individual Claude user connects it in three steps:

1. Navigate to Settings > Connectors.
2. Find "NPI Registry".
3. Click "Connect".

Jamal can then try a prompt such as "Validate NPI 1043248818 and show me their credentials and specialty." The steps above are the individual path. On Team and Enterprise plans, organization owners add the connector for their team from Admin settings > Connectors.